A procurement coordinator wants an automated helper that gathers supplier quotes into a summary. He can describe the task in a few sentences, but he has never written code, and he does not know which AI model would suit the job or what setup should run it.

Runlayer Agents, a feature of the Claude-powered platform Runlayer, fits his position. It lets users build agents from natural language prompts, so his plain description of the task is the starting point. The agents it produces are governed, in keeping with Runlayer's role as an AI security and enablement platform. He also does not have to settle the technical choices alone, because Runlayer suggests the best model for the agent and the best harness, the setup the model runs in.